**Comparing the Parties to Trial Data Handling**

Section 10.1.9 of the NIH/FDA protocol template for Phase 2 and 3 Investigational New Drug (IND) or Investigational Device Exemption (IDE) trials involves several parties. The template is an asset of the clinical-trial-protocol skill in Anthropic's anthropics/healthcare repository.

| Party | What the template says |
|---|---|
| Each participating site | Will keep appropriate medical and research records, complying with International Conference on Harmonisation Good Clinical Practice (ICH GCP) and with regulatory and institutional requirements for protecting participant confidentiality. |
| Authorized representatives of the NIH, sponsor and regulatory agencies | In an NIH-sponsored or NIH-affiliated study, will be permitted by each site to examine clinical records, and to copy them when applicable law permits. |
| Data Coordinating Center (DCC) | In the customizable example text, provides the 21 CFR Part 11-compliant data capture system. |

The representatives' access serves audits, quality assurance reviews, and evaluation of study safety, progress and data validity. Protocol authors are asked to describe who will have access to records.

The DCC's system receives clinical laboratory data and clinical data, the latter including adverse events, concomitant medications and expected adverse reactions and entered directly from source documents. It has password protection and internal quality checks, automatic range checks among them, to identify data that look inaccurate, incomplete or inconsistent.

Other duties are left for the protocol to describe. It should set out data handling and record-keeping responsibilities for the IND/IDE sponsor (if applicable), award site, clinical sites, laboratories and DCC. That description covers data collection, review of data, trial materials and reports, retention of source documents, coding dictionaries, and reconciliation processes if applicable. When data are generated in one location and transferred to another group, both parties' responsibilities should be described.